Keeping prices and products tied to what is really in a store's catalog is one safeguard Anthropic designed for agents that talk to shoppers. A second concerns selling behavior, where manipulative upsell patterns are avoided. Anthropic describes the catalog-data guardrails and the restraint on upselling as features of the shopping agent in its commerce blueprint for Claude.